One of a mobile developer's background Claude Code sessions has stopped to ask her something, and she wants to reply quickly, without fully switching into it and breaking her focus on other work. Agent view, the screen in the Claude Code CLI that lists all of a user's sessions (a research preview since May 11, 2026), offers two ways to act on a row. Selecting the row lets her peek at that session's last turn and answer inline, right there in the list. Pressing Enter does something different: it attaches her to the session. For a short question, she selects the row and types her answer; when she wants to work inside that session, she presses Enter.